The six optional tool definition properties of the Claude API are `cache_control`, `strict`, `defer_loading`, `allowed_callers`, `input_examples`, and `eager_input_streaming`. They are set on individual entries of a request's `tools` array and govern how a tool is loaded, who can call it, and how its inputs are validated. User-defined tools accept such properties, and so do the tools that Anthropic provides. Support is uneven across tool types, however: `eager_input_streaming` is limited to user-defined tools, `input_examples` is unavailable on server tools, and the wait tool takes only `cache_control`.